**How to run Claude Opus 5.5 in fast mode on Microsoft Foundry**

These steps apply to a self-hosted Claude Managed Agents server whose inference provider, the service answering its model calls, is Microsoft Foundry. The `inference.provider` setting calls it `foundry`, alongside the other values `anthropic` (the Claude API), `bedrock`, `vertex` and `gateway` (your own model gateway, with its `format` setting). If you lack access to self-hosted Claude Managed Agents, request it from your Anthropic account team.

Foundry treats fast mode as a distinct model. Each request sent to that model runs in fast mode and costs more than the standard price, so point at it only the agents that should run this way.

1. In Microsoft Foundry, deploy the `claude-opus-5-5-fast` model, and use exactly that name for the deployment.

2. Add the model ID to the server's YAML settings file, then apply the change:

   ```yaml
   models:
     settings:
       claude-opus-5-5-fast: {}
   ```

3. For each agent that should be fast, set its model to `claude-opus-5-5-fast`. Omit `speed` (`Speed` in C# and Go).

The procedure differs from the one for `bedrock` and for gateways in a format other than `anthropic-messages`. On those, fast mode is off by default and is enabled by setting `fast_supported` to `true` in a model's entry, provided that the provider serves the model in fast mode. Carrying that habit over to Foundry breaks things: with `fast_supported` on the standard `claude-opus-5-5` model, every turn fails for agents that request fast mode. On `vertex`, neither procedure applies, because fast mode is not offered there.